**`inference.project_id` and `inference.region` on Google Cloud**

`inference.project_id` names the Google Cloud project in which a self-hosted Claude Managed Agents server makes its model calls, and that project is billed for them. It applies under `provider: vertex`, for Claude Models on Google Cloud (Google managed). Next to it, `inference.region` is required. It takes `global` or a location of Google Cloud's Agent Platform that offers your models.

```yaml
inference:
  provider: vertex
  region: us-east5
  project_id: my-project
```